# Worked example: importing 142 contacts with a few failures

Suppose a user of the TRES Finance plugin for Claude Code hands the tres-import-contacts skill a file with 142 valid rows, each mapping a blockchain address to a name, and 90 of them also carry tags. Suppose also that the name mutation fails for three addresses and every other call succeeds.

**Sending the calls.** The skill says the TRES API offers no bulk endpoint, so the import needs 142 name mutations and 90 tag mutations. An import of under 20 contacts would fire all names in parallel and then all tags in parallel. At 142 contacts the batching rule applies instead: 10 parallel calls at a time, so that the API isn't overwhelmed.

**Reporting progress.** Updates come every 25 contacts. The first reads "Imported 25/142...", and others follow at 50, 75, 100 and 125.

**Handling the errors.** None of the three failures halts the run. The skill directs Claude to log each error, continue with the next row, and keep the failures for later.

**Summarizing.** Once all mutations have completed, the summary has three parts:

- the total contacts imported successfully, meaning the name was set (139 here)
- the total contacts with tags set
- the failures, each shown with its address and error message (three here)

**Retrying.** Because there were failures, the skill suggests running it again with the same file. The 139 contacts already imported will just be updated, since the mutation is idempotent for names, meaning that repeating it with the same values leaves the same result.